When Claude Code shows a startup message with `Your Claude session has expired` or `before a session can start`, the session is being held back. If the sign-in has expired, running `claude auth login` resolves it. If Claude Code lacks both the organization's settings and a recent cached copy, confirm that the machine reaches `api.anthropic.com`. Both cases stem from Anthropic usually requiring an organization's server-managed settings before a session begins on a Team or Enterprise claude.ai login saved by the CLI or the VS Code extension, a requirement that overrides the ordinary launch behavior.